**MCP server skills through the SDKs or claude.ai/code: supported?**

Not during the beta. Skills over MCP, which lets an MCP server deliver skills alongside its tools, isn't available in Claude Code used through cloud platforms, claude.ai/code, or the SDKs while the beta lasts. The Claude Code surfaces that Anthropic listed for it on November 24, 2026 were the terminal and the Desktop app's Code tab, on v2.1.331 or later, with the VS Code extension rolling out at that time.